Removing a metadata key can be rejected just like editing or adding one. On a self-hosted Claude Managed Agents server, all three kinds of session update return `400` when the key is one that the server forwards in order to obtain short-lived gateway tokens. Have the values ready before the session is created and supply them at creation, because forwarded session metadata can't change afterward.